**If k12-check-for-understanding outputs slides, I assume `references/output.md` gets ignored, since that file is about the HTML output. Correct?**

Not quite. In Anthropic's k12-check-for-understanding skill, `references/output.md` still decides the content when the check is rendered as Claude slides. It governs the items, including their exact wording and order, what a figure's description is allowed to say, which sections the teacher guide has, and the rule that no provenance appears. The part that drops away is the file-specific material: the file names, styles and HTML templates in `references/output.md` are only for the file path. So a slide-based check follows the same content rules, while its presentation comes from elsewhere.